**One of my Claude Managed Agents sessions is busy with work I no longer want. Can I delete or archive it mid-task?**

Not while its status is `running`, which means that the agent is actively executing. Claude Managed Agents (beta) allows neither archiving nor deleting in that state. Stop the agent first: send a `user.interrupt` event by itself, then wait for the session to reach `idle`. In the Python SDK you can check with `client.beta.sessions.retrieve(session.id)` and read `.status` on the result. Once the status is `idle`, call `client.beta.sessions.archive(session.id)` or `client.beta.sessions.delete(session.id)`. An interrupt doesn't end an open workflow run, so ask the agent to stop its runs or wait for them to end as well.